**We spend a lot of time on job postings and the people connected to them. Looking at Sumble for Claude, what tools does it give us for that?**

Sumble provides six tools across those two areas. The job tools are `FindJobs`, `GetJobDescription` and `FindRelatedPeopleToJob`. The people tools are `FindPeople`, `EnrichPerson` and `FindRelatedPeopleToPerson`. Two of the names begin with `FindRelatedPeopleTo` and differ only in the ending, `Job` or `Person`. Sumble's Claude marketplace listing says the plugin can track hiring signals from job postings, find decision-makers by job function and seniority, and enrich contacts with email addresses.